A coding bootcamp lets agents run student-submitted code in sandboxes on Kubernetes. Its administrator wrote network policies that close off outbound traffic and considers the matter settled. The upgrade to self-hosted Claude Managed Agents 0.20.0 calls for two further security checks.

The first concerns pings. Some Kubernetes network plugins let pings bypass network policies, so a sandbox might be able to send data out that way even with the policies in place. The administrator should check that pings are blocked on the cluster.

The second applies on both Kubernetes and Docker Compose. Earlier releases could expose secrets, so the team must check which secrets to replace. The entries for later releases in the new archive's `CHANGELOG.md` are also worth reading for security fixes that call for replacing keys.